**I'm extracting invoice fields with Claude via the OpenAI SDK and want to tell the model what my JSON schema is for. Where should that note go?**

Write it as a `description` inside the `schema` object itself. With Claude's OpenAI SDK compatibility layer, the feature that lets an OpenAI client call the Claude API, there are two places that look plausible, and only one works. The outer field, `response_format.json_schema.description`, is ignored, so a note such as "Fields from a supplier invoice" placed there has no effect. Move the same sentence one level down, into a `description` within `schema`. The surrounding `response_format` still has to be `json_schema` with `strict: true`, since any other value returns a 400 error.